A procurement lawyer gets a message from a team that wants to try a new AI tool, and nobody can say who signs off or how long an answer should take. A colleague separately asks whom the company tells when AI has been used. The policy-starter skill in the ai-governance-legal plugin, from Anthropic's claude-for-legal repository, has a checklist item for each matter.

Approval and review, the third section it offers for an AI policy, covers who approves a new tool, who approves a new use case, how the review request is filed, and what the SLA is. Disclosure, the fourth, covers disclosure to clients (for firms), to courts, to counterparties, to employees, and to end users of an AI feature. Both belong to the skill's default starter pack for a team that has never had a policy.